The Prometheus metrics endpoint of a self-hosted Claude Managed Agents server is off by default. It asks for no credential, so the address where it listens determines who can reach it. If you set the environment variable `OTEL_METRICS_EXPORTER` to `prometheus` and set no address, the endpoint listens on `localhost:9464`, which only the same machine can reach.

```
OTEL_METRICS_EXPORTER=prometheus
```